# Practice Problems: Claude Opus Models and Retirement Rules

These exercises concern Claude Opus models on the Claude API. Active means fully supported and recommended; Retired means no longer available.

**Problem 1.** List the active Opus models from latest to earliest tentative retirement date.

*Answer.* Each date is a "not sooner than" date: `claude-opus-5-6` (December 21, 2027), `claude-opus-5-5` (September 22, 2027), `claude-opus-5` (July 24, 2027), `claude-opus-4-8` (May 28, 2027), `claude-opus-4-7` (April 16, 2027), and `claude-opus-4-6` (February 5, 2027).

**Problem 2.** A batch script sends `claude-opus-4-1-20250805` to the Messages API on the Claude API in September 2026. What comes back?

*Answer.* A 404 `not_found_error`. That model was deprecated on June 5, 2026 and retired on August 5, 2026, and requests to retired models fail.

**Problem 3.** A team on `claude-opus-4-6` worries that the model could vanish without warning once February 5, 2027 arrives. Is the concern justified?

*Answer.* No. For publicly released models, Anthropic gives at least 60 days' notice before retirement. It posts the announcement on its model deprecations page and emails customers with active deployments of that model on the Claude API. A team on a cloud platform, even one Anthropic operates, should check the applicable dates itself instead of relying on email.

**Problem 4.** A service on `claude-opus-4-5-20251101` needs a new model. What is the deadline, and what are the recommended replacements?

*Answer.* The model was deprecated on November 23, 2026 and retires on the Claude API on January 22, 2027, along with its undated ID `claude-opus-4-5`. The recommended move is to `claude-opus-5-6`, or to `claude-opus-5-5` for an organization that can't meet Claude Opus 5.6's data retention requirement.